A question about revenue, charges or refunds may call for a report, a ranking, a comparison or a trend drawn from Stripe, QuickBooks, PayPal, Xero, Chargebee and Braintree. In Claude, the Windsor.ai for Finance plugin meets that kind of request through Windsor.ai with a skill named `finance-insights`.